**Q: For the commerce-agents merchant agent on Managed Agents, can I treat every `requires_action` stop as a request to approve a change?**

No. A `session.status_idle` event with `stop_reason: requires_action` means that an `always_ask` tool, one that pauses for confirmation, is waiting. Both `apply_change` and `save_memory` pause this way, so your portal has to dispatch on the tool name.

When the waiting tool is `apply_change`, the change is already on a preview card. The operator's answer on that card becomes your portal's `user.tool_confirmation`, and the MCP server you host applies the change when the confirmation arrives.